**`TraceContextPropagator.Inject` for Claude API calls without the SDK (C#)**

`TraceContextPropagator`, from `OpenTelemetry.Context.Propagation`, writes trace context into a carrier through its `Inject` method. For C# code that calls the Claude API by raw HTTP or another client instead of the Anthropic SDK, the carrier is the outgoing `request`. Injecting the active span's context into its headers connects the Claude API spans to your traces.

```csharp
new TraceContextPropagator().Inject(
    new PropagationContext(Activity.Current?.Context ?? default, Baggage.Current),
    request,
    (carrier, key, value) => carrier.Headers.Add(key, value));
```